Thousands of people at Block work with AI, each learning individually what works and improving the systems they use. That individual learning is not what marks a mature organization, in Bradley Axen's view: maturity arrives once the context and organizational knowledge are remembered by the system rather than by single people. Axen, who leads AI capabilities at Block, offered this in October 2026 as his advice to engineering teams using frontier models, in a conversation with Anthropic.